`DIR/index.md`, kept in the run directory `DIR` of the math-proof plugin's siege skill, records the status of each query (a question sent to a worker). A line has this shape:

```
query | status | abstract
```

Sometimes it is followed by a second part:

```
| re-run: status | abstract
```

Whenever that re-run part is present, its status is the one that holds, not the first status on the line.